The saved chart settings at a radio station group still describe the old, breached link to Claude, and the engineer intends to keep them. That works for an MCP tunnel in Claude Enterprise unless its banner said "This is a beta tunnel." After the Owner creates the new tunnel and before you install, edit three Helm values: change `tunnel.id` and `tunnel.domain`, and set `tunnel.connectTokenSecret` to the Secret of the new token.

Argo CD adds a few steps:

1. Make the changes in the Application. Its name is safe to keep, because its stack is stopped.
2. Record the current `setup.skip` value.
3. Set `setup.skip: false`.
4. After the first successful sync, restore the recorded value and automated sync.

The new install still needs new tokens and a new certificate authority (CA).